A tool lock on a plugin's MCP server can go unenforced in Claude Desktop on 3P when the same server also appears in `managedMcpServers`, matched by URL or, failing that, by name. The remedy is to write the lock in that entry's `toolPolicy`. The overlap has no such effect on an operating system where the matching local (`stdio`) entry lacks a `command`; there the plugin-side lock is the one that counts. The key that yields in the ordinary case, and applies in the exception, is `orgPluginSettings`.